# Review Comments on a Team's MCP Server Plan

A team building a Model Context Protocol (MCP) server drafted a plan based on the MCP roadmap updated on 2026-11-16. Four statements from the draft follow, each with the reviewer's comment.

> "Everything on the roadmap is guaranteed for the next release."

**Change this.** The roadmap gives the Core Maintainers' vision for six to twelve months, with priority areas and expected deliverables from Working and Interest Groups. It is current thinking, not a commitment. Items can be deferred or delivered differently, priorities can move, and unlisted work can still ship.

> "Tasks is part of the core protocol."

**Not yet.** Tasks, defined in Specification Enhancement Proposal SEP-2663, is an extension. Further work toward eventually bringing it into the core is expected, so describe it as an extension.

> "We will cache tool call results with ETags today."

**Separate what was added from what is planned.** The protocol revision that was most recent when the roadmap was updated added `ttlMs` and `cacheScope` (SEP-2549), and it added them to list results and resource reads. ETag support is a planned extension of caching from the Transports Working Group. It should allow versioning the results of primitives, tool calls in particular.

> "Features built for remote servers work the same way locally."

**Do not assume so.** The 2026-07-28 release made a remote MCP server a normal HTTP workload, and headers and status codes increasingly carry transport-level information. An HTTP-native feature without its own stdio-specific design doesn't work locally. The same split is why SDKs maintain two transport pipelines. The plan should also account for protocol metadata that is duplicated across HTTP headers and message fields, which servers have to cross-validate.